**My `tool_uses` trigger count seems lower than the number of calls made. Some were async and got `status: "running"`. Related?**

Yes. With async tools on the Claude API, you can answer a tool call with `status: "running"`, and tool result clearing (`clear_tool_uses_20250919`, context editing beta, header `context-management-2025-06-27`) treats that call as exempt. It isn't counted toward a `trigger` expressed in `tool_uses`, and it isn't counted for `keep` either. The exemption covers clearing as well: the strategy never clears the call, and never clears any of its results, including after the call has ended. Plan for those tokens to remain in the prompt.